**I run email for a small team and our open rates have been all over the place. Does the Customer.io connector help with the emails themselves, or is it just for data?**

It handles both. Through the Customer.io connector listed in the Claude marketplace, Claude can draft emails, QA them, and publish them in Customer.io's Design Studio. On the measurement side, Claude can analyze deliveries, opens, clicks, and conversions, and it can diagnose deliverability. For a team watching open rates move around, that means you can ask Claude to look at the performance numbers and also have it prepare a new email. The connector's listing suggests prompts such as "Draft a re-engagement email and QA it" and "Why did deliveries drop this week?"